Will a stored file work with the Claude model that a Messages request names? The deciding question is whether that model accepts the file's type. For an image the answer is yes on any current Claude model. For a PDF, model support is specified with the PDF feature, and for other types sent to the code execution tool it is specified with that tool. Wherever the type is supported, a Files API `file_id` reference is supported too.